# Types and Protocols of the Zoom Contact Center iOS SDK

Anthropic's knowledge-work-plugins repository on GitHub includes a partner-built Zoom plugin, a Claude plugin for planning, building and debugging Zoom integrations. Its contact-center skill contains an iOS reference map, a short index of the names used in the Zoom Contact Center iOS SDK. The map sorts the SDK's type and protocol names into three groups, and every one of them begins with the prefix `ZoomCC`.

The first group holds the core types, of which there are four: `ZoomCCInterface`, `ZoomCCContext`, `ZoomCCItem` and `ZoomCCCampaignInfo`.

Service protocols form the second group, which also has four members. They are `ZoomCCService`, `ZoomCCChatService`, `ZoomCCVideoService` and `ZoomCCScheduledCallbackService`. Three of these names carry a qualifier (chat, video or scheduled callback), while `ZoomCCService` carries none.

The third group, the delegate protocols, has three members: `ZoomCCServiceDelegate`, `ZoomCCChatServiceDelegate` and `ZoomCCAppLifecyleDelegate`. The map spells the last of these with "Lifecyle", which has no second "c", and not with the dictionary spelling "Lifecycle".

The map gives names only and points elsewhere for detail. It identifies two primary references for the SDK. One is the web page at https://marketplacefront.zoom.us/sdk/contact/ios/index.html. The other is the set of SDK headers, such as `ZoomCCInterface.h`, which are packaged in the iOS SDK zip. A developer who has that zip therefore already holds one of the two primary references for the SDK's API.